**Q: Which matter types can I pick at intake in ip-legal? Is open source work covered?**

Yes, it appears as OSS compliance. When a matter is created with `/ip-legal:matter-workspace new <slug>`, the intake in the ip-legal plugin of Anthropic's claude-for-legal repository offers nine matter types. Two concern trademarks: trademark clearance and trademark enforcement. Two concern patents: patent FTO (freedom to operate) and patent infringement. The remaining named types are DMCA, IP clause review, OSS compliance and portfolio maintenance. The ninth option, "other", is available for a matter that fits none of those eight categories.